A developer behind a recipe-planning app catches failures from Claude with lines like `if (error.message.includes("rate"))`. Each branch hunts for a different phrase in the error text, and the catch block has become a list of guesses about wording.

The Claude API TypeScript SDK, `@anthropic-ai/sdk`, removes the guessing by throwing typed exception classes. The kind of failure is carried by the class of the thrown object, so the code should test it with `instanceof` and never match strings in the message.

```typescript
import Anthropic from "@anthropic-ai/sdk";

function report(error: unknown) {
  if (error instanceof Anthropic.RateLimitError) {
    console.error("Rate limited - retry later");
  } else if (error instanceof Anthropic.APIError) {
    console.error(`API error ${error.status}:`, error.message);
  }
}
```

Here `error.message` still gets printed for a human reader, while the branch itself is chosen by class.